**Beginner here. My app offers a `render_video` tool for one step only, using `tool_addition` and then `tool_removal`. Renders take minutes. Will async work?**

It will. On the Claude Messages API, a custom tool that a `tool_addition` block defines mid-conversation can have async calls. Answer the `render_video` call with a `tool_result` whose `status` is `"running"`, then send another `tool_result` for the same call, called a late result, when the render is done.

The removal doesn't close the call. After a `tool_removal` block withdraws `render_video`, the call still accepts late results. Leave the wait tool out of that removal: a request with a running or late result returns a 400 error unless the wait tool is available after the last message.